# Code review: Google Cloud data controls sent with the wrong key

**Change under review.** A provisioning script for a Claude Console organization sends two Admin API requests that set the encryption keys or buckets for Claude Models on Google Cloud (Google managed):

```
POST /v1/organizations/providers/google/projects/{project_number}/data_controls
POST /v1/user_profiles/{user_profile_id}/providers/google/data_controls
```

The script authenticates with a Console Admin API key. The author's note says: "These are sensitive actions, but **Allow API keys to perform sensitive actions** is on for us, so the key is enough."

**Comment 1 (blocking).** That setting doesn't open every sensitive action to this key type. A Console Admin API key isn't owned by any user or service account, and for that reason a few requests stay closed to it. The `data_controls` requests are among them, so neither call can be sent with this key.

**Comment 2.** Please switch to access tokens, and note that the scopes differ. The project request takes a token with `org:admin`. The user profile request needs `user:developer` or `workspace:developer` instead.

**Comment 3.** Clear the key from the environment before running. When a key and a token are both set, the SDK and the `ant` CLI send the key.

```bash
unset ANTHROPIC_API_KEY
```

**Comment 4.** If the provisioning tool accepts nothing but an API key, replace the Console Admin API key with a personal key or a service account key that's scoped to the organization. That route still relies on the setting, since API keys of all types are barred from sensitive actions by default.